A financial analyst who writes occasional scripts wants to build an assistant that picks from many tools on demand. She is unsure whether she knows enough to follow a hands-on guide, since she has written Python but has never defined a tool for Claude.

The Claude Cookbook recipe "Tool search with embeddings", which teaches semantic tool search through a single `tool_search` tool, lists two pieces of required knowledge. The first is Python fundamentals: being comfortable with functions, dictionaries and basic data structures. The second is a basic understanding of Claude tool use, and the recipe recommends reading the Tool Use Guide first. Her gap is the second item, so she should read that guide before starting. Her dictionary skills apply directly, because each tool in the recipe is a Python dictionary with `name`, `description` and `input_schema` keys.